**How many characters is a million tokens? Sizing inputs for Claude Opus 4.7.**

Roughly 2.5M Unicode characters, or about 555k words. Those estimates apply to the current Claude tokenizer, the component that splits text into tokens, which was introduced with Claude Opus 4.7.

Models released before Claude Opus 4.7 fit about 750k words into 1M tokens. An estimate carried over from one of them will overstate how much text fits in the 1M-token context window of Claude Opus 4.7, so a 600k-word input that fit an older model's million tokens lands above the roughly 555k words available here. For smaller windows, Anthropic's rule of thumb is that 200k tokens is roughly 150k words. All of these figures are approximations.